Checks run by risk detection on a self-hosted Claude Managed Agents server transmit data to your inference provider, through which the reviews by Claude Haiku 5.5 are made. For each session a check reviews, the session's content is sent. That content includes any credential that appears in a tool result, so consider this before turning the feature on.